There are two ways to find out what rate limits apply to an organization that uses Claude Models on Google Cloud (Anthropic managed). Code can read them through the Rate Limits API, and a person can open the Claude Console and visit `platform.claude.com/spending/rate-limits`. The badge there doesn't reveal the usage tier, because all organizations on the offering see the same label: **Custom tier**.